**Is "Claude stopped early: max_tokens" the same sort of problem as a 400?**

They are different, and each has its own remedy. The program in Anthropic's "Build an async tool loop" tutorial prints `Claude stopped early: max_tokens` when a response's stop reason is `max_tokens`. Raise the value in the loop's request, which is 1024 in the Python version, and run the program again:

```python
response = client.messages.create(
    model="claude-opus-5-6",
    max_tokens=1024,  # raise this value
    tools=tools,
    messages=messages,
)
```

When the program exits with a 400 error from the Claude Messages API, read the error's message and look it up in the documented list of async tool errors.